`bedrock-mantle:CallWithBearerToken` and `bedrock:CallWithBearerToken` are the two IAM actions an AWS administrator denies to stop IAM users from calling Claude on Amazon Bedrock with long-term bearer tokens, which AWS calls Amazon Bedrock API keys. Each action belongs to one endpoint and pairs with its own condition key:

| Endpoint | Action to deny | Condition key |
| --- | --- | --- |
| `bedrock-mantle` | `bedrock-mantle:CallWithBearerToken` | `bedrock-mantle:bearerTokenType` |
| `bedrock-runtime` | `bedrock:CallWithBearerToken` | `bedrock:bearerTokenType` |

One token is accepted by both endpoints, so the blocking policy carries two Deny statements, one per row.